Anthropic's Claude Managed Agents cost comparison between Claude Haiku 4.5 and Claude Haiku 5.5 rests on a single run for each model, made on October 7, 2026. Its dollar figures are token costs only. Anthropic priced every request individually at list prices and assumed prompt caching with the 5-minute duration. Session runtime was excluded, so the figures describe what the tokens cost and not the full cost of the sessions.